`allowed_hosts` lists the hosts that a Claude Managed Agents (beta) cloud environment with `limited` networking opens to sandbox code. The list has no effect on what you attach. Files, memory stores, and GitHub repositories that you attach remain available to the agent whatever the list contains, so a short list such as `["help.example.com"]` does not cut the agent off from them.